**Saving, finding and sorting files by asking Claude**

Someone who wants Claude to save a poem as a text file on the desktop, pick out work-related documents in the downloads folder, or gather desktop images into a new folder called "Images" can type the request in plain language. One example is "What work-related files are in my downloads folder?" These requests work in Claude Desktop once it is connected to the Filesystem Server, an MCP (Model Context Protocol) server that runs on the person's own computer. The server reaches only the directories listed in its configuration, and every operation waits for the person's approval.